Readers trust work more when they can see that its author used AI thoughtfully. Authors benefit from a documented verification process that shows their judgment, and from a clear record of their own part in the final output, which protects them. Teams can only develop shared standards for tools like Claude once AI use is visible. A single document serves all of these purposes: an acknowledgment of AI's role and the author's responsibility, called an AI diligence statement.